A founder whose product drafts real-estate listings is forecasting next quarter's Claude bill. She saw an 87% saving quoted for a model upgrade and typed it into her spreadsheet.

That number belongs to one coding benchmark, and the size of an upgrade's saving depends on the work. The published figures differ widely:

| Upgrade | SWE-bench Pro subset, per solved task | General figure |
| --- | --- | --- |
| Claude Opus 5 to Claude Opus 5.5 | 78% less | 40% on typical workloads |
| Claude Sonnet 5 to Claude Sonnet 5.5 | 87% less | Up to 30% for most work |

On the SWE-bench Pro subset, an agent works alone on one written coding task and tests check the result. Listing copy is a different kind of work. For her forecast, she should run a sample of listing requests on both the old and new model and compare score and cost per completed task.